`doc-tree` is a block in the html-plan plugin, from the GitHub repository anthropics/claude-plugins-community, that shows which files exist. It is written as an indented file tree in plain text. A leading `+` marks a new entry, `~` marks a changed one, and a note follows `#`. The skill's blocks reference says to use it only when none of the main blocks fits.

```html
<doc-tree caption="One new folder.">
<script type="text/plain">
server/src/
  + scheduled/     # all new
  ~ mail/send.ts   # called, not changed
</script>
</doc-tree>
```